**Q: I've built a few agents before, and I read the commerce-builder identity rule as "once the session starts, nothing but the session id travels on requests." Is that what the scaffold enforces?**

A: Yes, and `/scaffold-commerce-agent` (anthropics/commerce-agents) checks it during its verify step. It greps the shell, meaning the service, console, or other code that wraps the agent, to confirm that after session start, requests carry the session id alone. No request field or tool argument may name a user, merchant, or operator. This is rule 10 of the plugin's commerce-trust-safety skill.

If you scaffolded both a shopping agent and a merchant agent, the verification checks, this grep included, are repeated per agent.